**How would I notice if an Access Transparency event from last year vanished from the Activity Feed or was changed there?**

A scheduled `axt-verify run` won't tell you, since it re-reads only the last 7 days of events rather than your full history. You need copies, so keep the events you export.

To check an older period, export that range from the Activity Feed again and compare the result with the copies you kept. You can additionally pass the fresh export to `axt-verify events FILE`, which proves each event in it is committed in the transparency log (in beta). Running `events FILE` on your old copies shows they are still in the log, but it doesn't re-read the feed, so it says nothing about what the feed serves now.